**Q: Could a Claude widget ever put a card number or password on my Home Screen?**

It's possible, though Claude is instructed to avoid it. For Home Screen widgets made with Claude for iOS, Claude is told not to show passwords, bank numbers, card numbers, or government ID numbers. That instruction isn't a guarantee, because text from a connected app (a connector you've linked to Claude) can still show one. If a widget displays email text from a connected app, for instance, a number inside that text could appear.

These widgets are in beta on the Pro, Max, and Ultra plans and run on iPhone or iPad with iOS 26.4 or iPadOS 26.4 or later.